Graciela has inherited an airline's test automation and can't find a stored Anthropic key anywhere in it. The jobs still get tokens, sometimes for the staging workspace and sometimes for the QA workspace.

A federation rule explains it. In the Claude API, a `FederationRule` is an authorization rule that binds an external OIDC identity to Anthropic. It evaluates its match conditions and mints an OAuth access token for the resolved target, which is currently always a service account. Each token is scoped to a single workspace where the rule is enabled. When the rule is enabled for more than one workspace, the caller chooses which at exchange time, which is why her jobs land in different places.

To change the rule, she calls `POST /v1/organizations/federation_rules/{federation_rule_id}` with an `org:admin` OAuth token; the response is the `FederationRule` object.